**We rolled out Claude a while ago and I have charts of activity, but no idea whether people find it useful. Is there a way to just ask them without sending another email?**

Yes, use Surveys. In a Claude Team or Enterprise organization, open the Analytics settings and go to Analytics > Surveys. From there you can put short questions to your users inside the product about what they're getting out of Claude, then review the answers in aggregated form. Your users meet the survey as a small card that appears in Claude Cowork or in chat. Owners and Primary Owners reach Analytics by clicking their initials in the lower left corner and selecting Analytics from the menu.